# Pull request: stop running migrations twice in the Managed Agents Python client

**Problem.** Our client answers a custom tool, `migrate_db`, for a Claude Managed Agents session created with async tools. It listed pending calls from the latest idle event and trusted every result in the stream. With async tools, a call can wait on us while the session is `running`, so the latest idle might omit it.

**Change 1: read the history, and note results first.**

```python
history = [e for e in client.beta.sessions.events.list(session.id) if e.processed_at]
for event in history:
    if event.type == "user.custom_tool_result":
        closed.add(event.custom_tool_use_id)
```

A set of seen event IDs keeps a call from starting twice. Calls in `closed`, and calls whose thread has terminated, are skipped. The server can close a call before we answer, and for a subagent's call a copy of the error result usually reaches the primary thread's stream, sometimes ahead of the call's own event.

**Change 2: look again before the irreversible step.** Our code keeps running after a close, so `migrate_db` tests `closed` before each step that can't be undone.

**Change 3: consult our record after a restart.** The seen set is empty then, and the history lists answered calls too. A call in our record is never started again. We send its result when we have it, or an error result saying that the outcome is unknown when the work was lost.

**Change 4: stop logging results as "sent by us".** A `user.custom_tool_result` can be the server's error result for a closed call, or come from one of the agent's scripts if its calls can use a credential the API accepts for that. One that precedes ours isn't ours, the call ID doesn't identify the author of a later one, and such a result proves no approval.